An application built on Claude Managed Agents holds two kinds of ID, and each goes with its own set of Java calls. Revising an agent, reviewing its versions or archiving it calls for the agent ID. Talking to the agent with a user message calls for the session ID instead. In the Java SDK (beta), the agent operations `update`, `versions().list` and `archive` are reached through `client.beta().agents()`, while message sending is reached through `client.beta().sessions().events()`.

```java
client.beta().agents().versions().list(agent.id());

client.beta().sessions().events().send(session.id(), EventSendParams.builder()
    .addEvent(BetaManagedAgentsUserMessageEventParams.builder()
        .addTextContent("Review the auth module")
        .build())
    .build());
```